To get single-day activity summaries for an organization from Go, send GET `/v1/organizations/analytics/summaries`. The Anthropic Go SDK represents each result as an `anthropic.AnalyticsSingleDayActivitySummary` and delivers the results inside a `*pagination.PageCursor` page. The query for this endpoint has the type `anthropic.OrganizationAnalyticsSummaryListParams`, and the method that wraps the request is `List` on `client.Organization.Analytics.Summaries`.

```go
// client is the SDK client, ctx is a context.Context
var query anthropic.OrganizationAnalyticsSummaryListParams
page, err := client.Organization.Analytics.Summaries.List(ctx, query)
if err != nil {
	return err
}
```